No choice of key opens the user, group, role, chat, file, or project endpoints of the Compliance API for a linked Claude Console organization with Enterprise Frontier Safeguards as long as the Claude Enterprise parent's Compliance API stays off. The status code shows which barrier was met. A 403 goes to Console Admin API keys, which are unable to hold the scopes involved. A 400 goes to properly scoped keys, and that error is named "Compliance API not enabled".